# `structuredContent` and `content` in an MCP App tool result

`structuredContent` is the object in a tool result that an MCP App's UI reads, where an MCP App is interactive UI that an MCP server renders inside a Claude conversation. The tool returns `content` alongside it, which is text for hosts that don't render UI. In the JavaScript MCP Apps quickstart, `roll_dice` puts `sides`, `count`, `rolls` and `total` in `structuredContent` and summarizes the roll as text in `content`.

```js
return {
  content: [{ type: 'text', text: `Rolled ${count}d${sides}: [${rolls.join(', ')}] total=${total}` }],
  structuredContent: { sides, count, rolls, total },
};
```